A podcast producer has a planning call on Google Meet this morning and wants to talk without typing notes. He also has a recording of an earlier conversation that he needs as text.

In the Meeting.ai plugin, listed in the Claude marketplace, the skill that handles both is `meeting-ai-record-meeting`. The listing says it is used when a user wants Meeting.ai to record, join, or take notes for an online meeting, and it names three platforms: Zoom, Google Meet, and Microsoft Teams. The same skill applies when the user wants to transcribe a recording, check whether a recording is done, or stop one.

So the producer can ask Claude to have Meeting.ai join the Google Meet call and take notes, then ask for the older recording to be transcribed. Checking on progress or ending the recording goes through this skill as well.